**OAuth install keeps failing in my `@zoom/rivet` app. That has to be a bad client secret, doesn't it?**

The client secret is not where the Zoom plugin's guidance points for this symptom. In the fast decision tree of the Rivet SDK preflight runbook, part of the partner-built Zoom plugin in Anthropic's `anthropics/knowledge-work-plugins` repository, a failing OAuth install maps to a redirect URI or state store mismatch, or to an unsupported receiver mode.

The matching options are `redirectUri` and `stateStore`, which the runbook lists as required for User OAuth modules. Check those two values for a mismatch, then confirm that the receiver mode in use is a supported one.